**Thinking block compatibility: Claude Mythos 5.2 and Claude Mythos 5.1**

Claude Mythos 5.2 reads Claude Mythos 5.1's thinking blocks, the reasoning content that a conversation sends back on later turns. A conversation that moves from `claude-mythos-5-1` onto `claude-mythos-5-2` therefore keeps its earlier reasoning. Compatibility runs one way only. Claude Mythos 5.1 can't read Claude Mythos 5.2's blocks, so the Claude API drops them and the request succeeds.